Farida leads Claude adoption at a marketing agency. She wants employees tinkering without asking permission, yet she dreads untested workflows landing in front of the whole company as if they had been checked. She already has a champions group of keen users. The Claude Enterprise posture called "Open build, reviewed spread" matches this. A posture is the organization's rule for who may create, share, and scale customizations such as skills and plugins. Here anyone can build for themselves, and promotion to the whole organization goes through review first. It suits organizations that want free experimentation and have a CoE or champions group able to vet what spreads beyond the builder. Farida sets Skill sharing on and Publishing to "Requires review". Nothing a member submits then reaches the organization library until a reviewer approves it.